**Tool use on the client side: the planning step**

Client-side tool use lets Claude, called through the Claude API, go beyond the text of its prompt: it can take actions and pull in information dynamically by asking the application to run a tool. A customer support agent built on it starts with an inventory, in which the developer writes down every external tool or API that the prompt should use. Anthropic's car insurance example, written in Python and run on `claude-opus-5-6`, keeps that inventory to a single entry, a quote calculator named `get_quote`.